In the playbook from Anthropic's forward deployed engineering (FDE) team, the owners of a live agent have two key responsibilities: measuring the agent, and keeping the agent and the SOP (standard operating procedure) in step. Measuring involves sampled QA on live output, regression evals on every change including model upgrades, and alerts on drift and on cost per case. When reviewers find a case the agent got wrong, it is added to the golden dataset, the set of real cases with inputs and expected outputs, so the next change is tested against it.